One setting too many or one setting too few can keep an upgraded self-hosted Claude Managed Agents server from coming up. The missing piece, for deployments that ran 0.14.0 or earlier, is an encryption key, which you supply through the database setting `CMA_STORE__CREDENTIALS_ENCRYPTION_KEY`. The leftover piece, for deployments that ran 0.15.0 or earlier, has to be deleted. Look for it under either of its names: `inference.attribution` or `CMA_INFERENCE__ATTRIBUTION`.